**What an Anthropic Directory listing means**

The Anthropic Directory (https://claude.ai/directory) lists connectors that Anthropic has reviewed against its listing criteria before adding them. That review is not a security audit: Anthropic does not security-audit or manage any Model Context Protocol (MCP) server. For people connecting Claude Code to MCP servers, Anthropic's advice is to write their own servers or to use ones from providers they trust.